The Illumina Example is Phase 4 of the Parameter Fixation Strategy in the scientific-problem-selection skill of Anthropic's Bio-Research plugin, and it illustrates constraints driving innovation. Illumina's approach to next-generation sequencing produced many short reads, which at first seemed a limitation and inferior to long reads. The skill credits that constraint with unleashing computational methods such as assembly algorithms, novel applications including RNA-seq, ChIP-seq and ATAC-seq, unexpected uses such as protein folding via sequencing, and biochemical creativity to work within the limits.